Choosing among several doctors close to home usually means weighing more than one factor. How far away each provider is, how each is rated, what clinical areas each focuses on, whether the insurance matches, how costs compare in relative terms, how much experience each has, and the details of each location can all be set side by side. The Claude plugin that offers this comparison of nearby US providers is Vital Care Finder.